**Just cloned anthropic-sdk-csharp. How do I get it building?**

Run two scripts from the anthropics/anthropic-sdk-csharp repository, bootstrap first and build second:

```sh
$ ./scripts/bootstrap
$ ./scripts/build
```

The repository's CONTRIBUTING.md gives these as the steps for setting up the environment, and says that together they install the required dependencies and build the Anthropic SDK for C#, the library for calling the Claude API from C# applications. This setup is meant for people working on the SDK's own source. An application that only consumes the published NuGet package installs it with `dotnet add package Anthropic`.